**The app won't connect after a hand-edited profile**

Owen, the only sysadmin at a small game studio, edited the managed configuration for Claude Desktop late on a Friday. On Monday his test machine refuses to connect.

The studio runs Claude Desktop on 3P (third-party) with Amazon Bedrock. Owen wanted in-app AWS sign-in, where users authenticate through IAM Identity Center inside the app, so he set `inferenceCredentialKind` to `interactive`. That key explicitly selects which credential the app uses. He included only three of the four `inferenceBedrockSso*` keys.

With `inferenceCredentialKind` set to `interactive` and a partial set of keys, the app treats the configuration as invalid. It logs an error that names the missing keys and does not connect until they are supplied. Owen opens the application log, reads which key is missing, adds it and redeploys the configuration.